**Where do I add "always confirm before emailing customers" in the autonomy prompt for Claude Fable 5.1 without weakening it?**

Add it after the opening, and leave the opening unedited. Anthropic's autonomy block, a system prompt addition that keeps Claude Fable 5.1 from ending its turn early, starts like this:

```text
You are operating autonomously. The user is not watching in real time and cannot answer questions mid-task, so asking 'Want me to…?' or 'Shall I…?' will block the work.
```

Telling the model that the user isn't watching carries much of the effect, so keep that wording as written. Follow it with a sentence of your own that lists the confirmations your product needs, such as the customer email. One caution applies: the block can make the model less likely to ask about ambiguous requests, so check that trade-off on your own tasks.